**Q: My understanding is that the Clinical Trial Forecast style guide wants the report's own timing ideas marked as such, but doesn't mandate one fixed phrase. Have I got that right?**

You have. The style guide of Anthropic's Clinical Trial Forecast skill is firm on the outcome: the report's own sequencing or timing must never read as if it were standard practice. It is flexible on the method, calling how to signal this "a judgement call". The options it gives are writing "we propose", writing "we estimate", or framing a passage as a plan. The rule belongs to the guide's "Facts versus ideas" principle, which keeps cited facts distinguishable from estimates, assumptions and the sponsor's plan.